# Decision guide: routing a subpoena with subpoena-triage

The subpoena-triage skill, part of the `litigation-legal` plugin in Anthropic's claude-for-legal GitHub repository, makes several routing decisions. These questions follow them.

**Does the skill fit the situation?** It does when a user says "we got a subpoena" or "served with a subpoena", or shares a subpoena, a CID (civil investigative demand) or a third-party document request for evaluation. The command `/subpoena-triage` takes arguments of the form `[path-to-subpoena] [--slug=custom-slug]`.

**Which side is the user on?** The skill is inherently defensive: the posture is respond, object or comply. It tells Claude to read `## Side` in the practice profile.
- Defense, the typical case: the framing matches the default.
- Plaintiff: the framing is still "subpoena served on us, how do we respond." Plaintiffs commonly receive witness subpoenas and third-party requests for their own records.
- A matter whose posture differs from the default side: Claude is to have the user confirm posture before going on.

**What type is the subpoena?** There are five classes: third-party-docs, third-party-depo, party, CID and grand-jury.
- Grand jury: Claude is instructed to stop, escalate according to the plugin's `CLAUDE.md`, and flag the subpoena for immediate escalation to criminal counsel.
- Any of the other four: triage continues.

**What comes after triage?**

| Condition | Hand-off |
|---|---|
| A legal hold is not in place | `/legal-hold --issue` |
| Materiality warrants it | `/matter-intake` |
| Party subpoena in an existing matter | `/matter-briefing [slug]` |